# Anatomy of an MCP connector request

Three parts make up a Messages API call that uses the MCP connector, the beta Claude Platform feature that connects Claude to remote Model Context Protocol (MCP) servers: a server list, a toolset and a beta header. The body below shows the first two.

```json
{
  "model": "claude-opus-5-6",
  "max_tokens": 1000,
  "messages": [{"role": "user", "content": "What changed this week?"}],
  "mcp_servers": [
    {
      "type": "url",
      "url": "https://mcp.example.com/sse",
      "name": "example-mcp",
      "authorization_token": "YOUR_TOKEN"
    }
  ],
  "tools": [
    {
      "type": "mcp_toolset",
      "mcp_server_name": "example-mcp",
      "default_config": {"enabled": false},
      "configs": {
        "tool1": {"enabled": true},
        "tool2": {"enabled": true}
      }
    }
  ]
}
```

**The server list** says where to connect. An `mcp_servers` entry holds `"type": "url"`, the `url`, a `name` and, for an authenticated server, an `authorization_token`. It has no `tool_configuration` field in the current format. When the server uses OAuth, getting the access token and refreshing it are the developer's jobs, and the token is what goes in `authorization_token`.

**The toolset** says which tools are on. This object, called an MCPToolset, sits in `tools` with the type `mcp_toolset`, and its `mcp_server_name` repeats the server's `name`. The one above is an allowlist: `default_config` turns tools off by default, and `configs` turns `tool1` and `tool2` back on. Both `mcp_servers` and the matching toolset are passed on each request.

**The beta header** is required. On the Claude API and on Claude Models on Google Cloud (Anthropic managed), any one of `mcp-client-2026-11-21`, `mcp-client-2026-09-15` or `mcp-client-2025-11-20` satisfies the requirement. Other cloud platforms list a shorter set that omits `mcp-client-2026-09-15`.